Someone building a ferry-booking assistant writes the proxy settings by hand and lists the route `timetable`. He wonders how a request for a long hostname such as `timetable.abcd1234.tunnel.anthropic.com` could ever match that short name.

The link between the two is `tunnel_domain`, a required field in `config/mcp-proxy.yaml` for MCP tunnels on Claude Platform (research preview). The proxy first removes this domain suffix from the incoming hostname. It then looks up what remains, the subdomain, among the keys of `routes`:

```yaml
tunnel_domain: abcd1234.tunnel.anthropic.com
routes:
  timetable: http://timetable-mcp:9000
```

Here the suffix comes off and `timetable` is found in the map. The field is mandatory in both Docker Compose flows, with and without programmatic access. The reference config fills it from a shell variable as `tunnel_domain: ${TUNNEL_DOMAIN}`, so export that variable before generating the file.